A fallback model chain in Claude Code is an ordered list of models to try when the primary model fails. Claude Code works through the entries in order. The fallback model serves the current turn only, so your next message goes to the primary model first again. After duplicates are removed, a chain holds at most three models, and Claude Code ignores any extra entries.